Noor teaches chemistry and wants help tidying a folder of Python grading scripts on her Windows laptop. She has never used version control, and an older Claude Desktop wouldn't start a coding session until she installed it.

An update removes that hurdle. Claude Desktop v1.49585.0 (2026-09-08) removed the Git requirement for local Code sessions that don't use a worktree (a separate Git working copy). On Windows, Git for Windows (Git Bash) was no longer needed to start a session. Noor can update, then start a local Code session in her folder without a worktree. The change did not cover sessions that use a worktree. One later exception applies on Windows: v20.24353.0 (2027-01-05) changed hooks so that a hook that is a `.sh` file needs Git Bash and doesn't run without it.